**What does Claude Code's `/claude-api` skill use when I'm on Claude Platform on AWS? I remember it reaching for curl.**

From Claude Code 2.1.304 it uses the `ant` CLI, a command-line tool. Your memory fits the earlier behavior: on Claude Platform on AWS, the `/claude-api` skill used to fall back to the SDK or to curl. The 2.1.304 release updated the skill so that it uses `ant` on that platform instead of those fallbacks. The changelog entry is specific to Claude Platform on AWS.